Repeating an upgrade of self-hosted Claude Managed Agents on Kubernetes overwrites the new release's values files, so a rollback begins by copying them somewhere safe. Those newer files aren't what the old server should run on, as any setting introduced in a later release keeps it from starting. It needs its pre-upgrade configuration instead: the old server values file plus every old sandbox values file, placed in the top directory of the old release's archive.